**Q: I want Claude on Bedrock to call my own functions. I assumed the Claude Academy course only gives that a single intro lesson. Is there more depth?**

Much more. The topic is called tool use, and the "Tool use" module of the Claude Academy course "Claude with Amazon Bedrock" follows its introductory lesson with eleven others. The first group covers the basic cycle: tool functions, JSON Schema for tools, handling tool use responses, running tool functions and sending tool results. Next come multi-turn conversations with tools, adding multiple tools and batch tool use. The module finishes with structured data with tools, flexible tool extraction and the text editor tool, followed by a quiz on tool use.